Claude for Outlook takes part in cross-app mode, the Claude for Microsoft 365 feature that lets Claude read from one app and make changes in another. One example is opening an attached letter of intent in Word with the Outlook thread already loaded as context. Another is pulling figures from an email thread into an open Excel model. In Outlook, Claude works with the email or event that is currently open.